Cold starts of seven or eight seconds are normal for the serverless function that a board-game rules assistant uses to receive its traces. The first export after a quiet spell tends to fail with a **Timeout** error in the Claude Console.

The Claude API sets deadlines for any endpoint configured as an OpenTelemetry destination, the place where it delivers spans. On each request, the endpoint must complete the TLS handshake within 5 seconds and send the response headers within 5 seconds. The whole delivery times out after 10 seconds, including any resend, such as the uncompressed resend that follows a rejected gzip request.

A function that needs seven seconds before answering misses the 5-second header deadline, even though it is under 10. The API retries timeouts later, but only a limited number of times, so the developer should keep the receiver warm or put a faster one in front.